Suppose a developer wants a Claude agent that reads uploaded files and already has prompt caching and compaction, without writing the agent loop. One of the two ways to build with Claude offers exactly that combination, with both features built in and the loop and tools run for the developer. That product is Claude Managed Agents, which is currently in beta.